Ultipa, a Model Context Protocol (MCP) server in the Claude marketplace, offers seven tools for looking up instances and the options available for them. Four concern instances themselves: `list_instances`, `list_deleted_instances`, `get_instance` and `get_instance_credentials`. The other three, `list_regions`, `list_instance_sizes` and `get_latest_version`, cover regions, instance sizes and the latest version.